**Can I rely on field order matching my schema?**

*My parser reads Claude structured outputs positionally: first value is the name, second is the date, and so on. Schema order is guaranteed, right?*

Only in one case, so read values by key instead. The ordering rules on the Claude API are:

- **Required properties in JSON outputs** follow the order of your schema's `properties`.
- **Optional properties** can, with most schemas, show up in any position.
- **Strict tool inputs**, meaning inputs to tools defined with `strict: true`, can have their properties in any order.

A positional parser can therefore break once a schema has an optional field, or once you reuse it for strict tool inputs. Looking each value up by its property name works in all three cases.